An aquarium's volunteer coordinator creates dozens of Slack channels before the summer season, and a developer's loop sets Claude up in all of them back to back. Partway through, responses turn into `429`, and the loop hammers the same request again at once.

A `429` from the Claude Tag API, a beta for Claude Enterprise organizations, tells the caller how long to pause. The `retry-after` response header holds a number of seconds; the loop should wait that long and then resend the request.

Two causes lead to this status. The organization may be over one of the Claude Tag API rate limits. Or, because these are setup requests, Slack may have limited the channel lookup that setup performs. The handling is identical for both, so the developer needs only one branch that reads the header and sleeps.